Two families of spend limit activity exist in the Compliance API feed (`GET /v1/compliance/activities`). `workspace_member_spend_limit_created` and `workspace_member_spend_limit_deleted` record Claude Code spend limits that are per-member or workspace-default, and `workspace_member_spend_limit_updated` records a new amount for a per-member Claude Code limit. `workspace_spend_limit_created`, `workspace_spend_limit_updated` and `workspace_spend_limit_deleted` concern something else: workspace-level API spend limits.